**Using Share on a Claude plugin**

**Share** appears at the top of a plugin's page and also in the plugin's menu in your plugins list. To use it on a Team or Enterprise plan, open a plugin you created or uploaded from your plugins list at claude.ai/customize/plugins/yours, in claude.ai or the desktop app. Select **Share**, add each person by name or email address, and confirm the share. Each person you name then gets the plugin in their own list of plugins.